The tool-call branch of Anthropic's Python loop for async tools (Claude Messages API) runs in a fixed order. The helper `take_finished` waits up to `limit` seconds, or only collects finished calls when `limit` is 0. Next, the new calls start and their answers gather in `first_results`. Last, `add_response` stores Claude's response and `add_results` stores one `user` message of results. An error during the wait therefore leaves no call unanswered in `messages`.

```python
late_results = take_finished(limit)
# start the new calls and fill first_results here
add_response(response.content)
add_results([*first_results, *late_results])
```